# How to Open an MCP Server in the Inspector's Web Client

These steps connect the MCP Inspector, the reference tool for debugging Model Context Protocol servers, to a local, published or remote server in the browser.

**1. Check Node.js.** You need 22.23.4+, 24.22.1+ or 26.12.1+. Nothing else has to be installed, as `npx` runs the Inspector directly.

**2. Read the server's README.** Commands and arguments differ for every server, so find the launch command before going further.

**3. Start the Inspector with the right target.** The Web client is the default mode, so these commands carry no mode flag. For your own local stdio server:

```bash
npx @modelcontextprotocol/inspector node path/to/server/index.js
```

For a published server, the command that launches it becomes the Inspector's arguments. The first line below runs an npm package and the second a PyPI package:

```bash
npx -y @modelcontextprotocol/inspector npx @modelcontextprotocol/server-filesystem ~/Desktop
npx @modelcontextprotocol/inspector uvx mcp-server-git --repository ~/code/mcp/servers.git
```

A remote HTTP server has no launch command to pass, so name its address with `--server-url` and add `--transport http`:

```bash
npx @modelcontextprotocol/inspector --server-url https://api.example.com/mcp --transport http
```

You may also run `npx @modelcontextprotocol/inspector` with no target and add servers later from the UI.

**4. Use the printed URL.** On launch the command prints a URL that carries an API token for that launch, and it opens the URL in your browser. To keep the browser from opening automatically, set `MCP_AUTO_OPEN_ENABLED=false`.